On a freshly set up laptop, a developer for a charity donation tracker runs a script copied from her old machine. It calls the Anthropic CLI (`ant`) with `--profile fundraising`, and the request fails even though a valid `ANTHROPIC_API_KEY` is exported.

This is the defined behavior from `ant` 2.17.0. A request made with `--profile <name>` fails if that profile doesn't exist or isn't logged in. The exported key can't step in, because the flag makes the request ignore `ANTHROPIC_API_KEY`, `ANTHROPIC_AUTH_TOKEN` and `ANTHROPIC_BASE_URL`.

A profile is the set of settings and tokens that `ant auth login` stores on disk, and the new laptop has none by that name. She can get that profile in place and logged in. She can also pass a credential with `--api-key-stdin` or `--auth-token-stdin`, which is the exception to the failure.